A notice that a credential was removed does not mean that someone targeted that credential. In Claude Managed Agents webhooks (beta), deleting a whole vault emits `vault.deleted` plus one `vault_credential.deleted` per credential inside it, and archiving a vault pairs `vault.archived` with a `vault_credential.archived` for each. The same credential events follow direct archival or deletion. The remaining two credential events are `vault_credential.created` and `vault_credential.refresh_failed`.